**If I share my Claude project with our People partners, they'll be able to read all my chats in it, won't they?**

No. Other members can't see your chats in a shared project unless you share those chats yourself. What they can open is the project's files, so leave out pay, health, and performance details about a person when you add files.

A project is the place where Claude keeps files and instructions that every chat started there uses. Project sharing is available on Team and Enterprise plans, and it lets your People partners work from the same handbook and the same rules as you.